Both `client.skills` and `client.beta.skills`, the non-beta and beta Skills API namespaces in the Claude SDKs, delete an Agent Skill in the same way after an integration has migrated off the `skills-2025-10-02` beta header. One delete call through either namespace removes the Skill along with all of its versions. Keeping the word `beta` in the call path does not bring back the old behavior, in which the Claude API returned a 400 error while any version still existed. The same holds for the language-specific spellings, such as `client.Skills` and `client.Beta.Skills` in C# and Go.